**Q: Were MVB Bank's digital workers designed to be reusable from day one?**

They weren't. A "digital worker" is MVB Bank's term for an automation that takes on routine manual work, and the first one was a standalone tool for a single loan operations process. According to Anthropic's case study on MVB Bank, the team then found that about 80% of the technical work is the same from one process to the next. That finding led MVB to rebuild its document-reading digital worker on Claude so that it could be reused, and governed the same way, wherever it runs. With the hardest step, reading the document, already built and governed, each new process starts from a worker the bank trusts.